Six phrases are available for the Claude sign-in button, which Claude Platform OAuth (beta) provides for signing in with Claude. A developer may use any of them:

- Sign in with Claude
- Sign up with Claude
- Continue with Claude
- Log in with Claude
- Link your Claude account
- Link your Claude identity

Anthropic's sample HTML for the button uses the first phrase, "Sign in with Claude". The service is in beta and might not be suitable for production use.